**Identifying the resource in a webhook event with the Anthropic Java SDK**

A webhook handler written in Java can read a resource's identifier from a field named after that resource, for example `session_id`. These named IDs were added to webhook event data on 2026-12-14, in version 3.22.0 of the Anthropic Java SDK. The field that the release deprecated at that time is `data.id`.